**Most removal requests are declined**

An owner facing a review that violates platform rules may hope to have it taken down. An honest answer describes how to request removal and adds that most such requests get declined, with no guarantee that the review will disappear. That claim about decline rates, and the instruction for Claude to pass it on instead of making a promise, come from the review-reputation skill in Anthropic's Small Business plugin.